A financial advisor at a small firm spends part of each morning jumping between windows. When a question comes up about a client's portfolio, she leaves what she is doing, opens another screen and runs the lookup by hand. She would rather type the question the way she would ask a colleague.

Black Diamond is a plugin listed in the Claude marketplace that addresses this. It provides client, portfolio, and performance data for advisors. According to its listing, the plugin connects Claude to Black Diamond so that users get answers from their data in plain language, without switching screens or running manual lookups. The listing at claude.com/marketplace/plugins/black-diamond has an "Add to Claude" link. Once Claude is connected, the advisor asks her question in ordinary words and the answer comes from her Black Diamond data.